**The knowledge-wiki example is about a corporate deal. We answer support questions from product documentation, so is the pattern still a fit for us?**

According to the README of the knowledge-wiki quickstart in anthropics/claude-quickstarts, it is. The pattern, reading a corpus once into a wiki in a Claude Managed Agents memory store and answering from it, is described as fitting any slow-changing corpus that agents query repeatedly. The README names three uses: M&A due diligence, which is the worked example, legal discovery, and support over product docs. The two conditions to check in your case are that the documents change slowly and that agents query them again and again.